Nadia blocked `git.example.com` for her team's agent sessions. A week later she noticed that the same Git server also answers under a second name and at its bare IP address, and her block covered neither.

That result follows from how a request hook works in Claude Code's self-hosted Agent Proxy. The hook, an executable named `request` that runs before Anthropic checks a request, gets the host name or IPv4 address that the client sent. A rule on one host name therefore covers only that name. If a block must cover the server itself, pass only the hosts you list and block the rest. Exit 0 passes the request on to Anthropic's check, and exit 2 returns a 403:

```sh
#!/bin/sh
read -r method target _ || exit 1
host=${target#*://}
host=${host%%[:/]*}
case "$host" in
docs.example.com) exit 0 ;;
esac
echo "host not on our list" >&2
exit 2
```